Client ID Metadata Documents (CIMD) give Model Context Protocol (MCP) clients IDs that are portable across authorization servers. Each such client ID is a self-hosted HTTPS URL, for example `https://app.example.com/oauth/client-metadata.json`, which the authorization server resolves on demand. Under MCP revision `2026-07-28`, no re-registration is needed when the authorization server changes. Pre-registered credentials and persisted Dynamic Client Registration credentials differ, since clients using them MUST re-register with the new server.